Two of the four steps in a Python port from the Claude Agent SDK to Claude Managed Agents (beta) are one-time setup. The agent and the environment are each created a single time, then shared by the sessions that follow. The other two steps are creating a session and exchanging events with it. A session refers to the setup through `agent={"type": "agent", "id": agent.id, "version": agent.version}` and `environment_id=environment.id`. The calls, in order, are `client.beta.agents.create(...)`, `client.beta.environments.create(...)`, `client.beta.sessions.create(...)`, and finally the `stream` and `send` methods of `client.beta.sessions.events`.